The invalid-address trigger is one of three ways a Claude Managed Agents webhook endpoint gets auto-disabled. It fires when the endpoint's URL resolves to a non-public IP address at connect time, and it takes effect immediately. The `disabled_reason` is set to `auto-disabled: endpoint URL resolved to an invalid address`. You can reverse the disable from the Console, though events that were emitted while the endpoint was off will not be replayed.